Two subsidiaries of a freight-rail logistics group sign workload tokens with their own systems. The first system sits on a private network that outsiders cannot reach. The second publishes its public keys at a known web address, and its owners want Anthropic to use exactly that address.

Both can be registered as federation issuers in Workload Identity Federation (WIF) through the Claude Admin API. An issuer records an OIDC identity provider, and its `jwks` field decides how Anthropic gets the signing keys.

The private system is not reachable from the public internet, so its key set is uploaded with the issuer:

```json
{"type": "inline", "keys": [...]}
```

The second system's JWKS endpoint, the URL that serves its key set, is named directly:

```json
{"type": "explicit_url", "url": "..."}
```

In Python, either value goes in the `jwks` argument of `client.organization.federation.issuers.create`, called with an `org:admin` OAuth token.